A hotel-supplies distributor rolled out Claude Enterprise to its sales staff, and an analyst-developer wants monthly usage figures in the company's reporting tool. She isn't sure who can grant her access, or where.

The person to ask is the organization's primary owner. Claude Enterprise organizations call the Usage and Cost Analytics API (beta) with a key that has the `read:analytics` scope. The primary owner turns on the Analytics API in claude.ai and then creates the key there, in that order.

One more detail matters for this company, since its regional branches are child organizations under a parent organization. A report that spans those children needs a `read:analytics` key created at the parent organization level. If her figures must cover every branch, she should say so in the request, so that the key is made at that level.